Yesterday an agent spent an hour reading a payments codebase and proposed a redesign. Today the tech lead wants two things: to carry on from there, and to try a different design without losing the first line of work. She has been pasting old output into new prompts.

The Claude Agent SDK offers two session operations for this. Resuming a session restores the full context from previous turns: the files that were read, the analysis that was performed and the actions that were taken. She needs the session ID, available from `ResultMessage.session_id` in both the Python and TypeScript SDKs.

Forking a session branches into a different approach without modifying the original. She resumes to continue the first redesign and forks to explore the alternative, and the fork leaves the original session as it was.